**Anchor activity (`shared.anchor_activity`)**

The anchor activity, required by rule R5 in the social studies reference of Anthropic's `k12-lesson-differentiation` skill, is a standard-aligned task for early finishers and must not be busywork. Examples include an additional source to analyze, a "so what?" extension question, or a connection to a current event. It is written in student-facing form in `shared.anchor_activity` and printed on every worksheet. An anchor activity that exists only as a description in the teacher plan is a failure.